A plain request in the chat is enough to start a job such as a literature review in Claude with Claude Science turned on. Writing "Use Claude Science to review the literature on this topic" describes the work you want done, and describing the work is the way to use a skill (a set of task instructions that Claude loads) from the plugin named **Claude Science**.